Knowing when to quit tailing a Claude Managed Agents session in Go depends on why the session went idle. If it is waiting for the client, keep reading, and respond to each paused tool call where that call's own event appears. For every other reason, leave the loop, which is labelled `tail:` so that the type switch can exit it. The reason is found in `StopReason.Type` on `anthropic.BetaManagedAgentsSessionStatusIdleEvent`, and the waiting case has the value `"requires_action"`.

```go
switch event := event.AsAny().(type) {
case anthropic.BetaManagedAgentsSessionStatusIdleEvent:
    if event.StopReason.Type != "requires_action" {
        break tail // label placed on the for stream.Next() loop
    }
}
```